**Theme Examples plugin: which marketplace category, what developer tier, and what ships with it?**

The Claude marketplace files Theme Examples under the Claude settings category. Its developer tier is Verified, the label for plugins that come from developers whose identity Anthropic has verified. As for contents, the listing's "What's included" entry shows a hook named `register.tsx`. The plugin itself is an example to read, copy and change, and it puts animated backdrops behind the chat in the Claude desktop app.